**Three limits that are easy to confuse in a Claude API agent**

An agent that uses server-side tools, such as code execution or web search, can meet three different limits.

The first belongs to the server. Those tools run in a sampling loop on the API side, and that loop has an iteration limit. Reaching it produces a response with `stop_reason: "pause_turn"`, and a further request from the client carries the turn on.

The second belongs to a manual loop, in which your code sends each request. It bounds how often you resume, which prevents an infinite loop. In Python:

```python
for _ in range(5):
    if response.stop_reason != "pause_turn":
        break
    messages.append({"role": "assistant", "content": response.content})
    # once a response has a container, also pass container=<last container.id>
    response = client.messages.create(
        model="claude-opus-5-6", max_tokens=16000, messages=messages, tools=tools
    )
if response.stop_reason == "pause_turn":
    raise RuntimeError("giving up: turn still paused after 5 resumes")
```

The third is `max_iterations` on the tool runner, the beta SDK helper that drives the tool loop for you. Starting with `anthropic` 1.1.0 for Python and `@anthropic-ai/sdk` 0.121.0 for TypeScript, the runner resumes a paused turn itself, and each resume uses up one of those iterations. A task that pauses often therefore leaves fewer iterations for other turns.

Releases older than those two versions behave differently at the first limit. The runner stops on the paused turn, returns it as the final message and raises nothing, so unfinished work looks complete. On such a release, handle `pause_turn` in a manual loop with the block shown here.